Claude Code is among the apps covered by a Claude Enterprise IP allowlist (beta), on the condition that users sign in with their Claude account. From an address outside the list, a user receives a 403 API error:

```
Your IP address isn't in this organization's allowed range.
```

The block doesn't reach that user's Claude Code cloud scheduled tasks, which keep starting runs on schedule or on GitHub events, with no time limit.